Two colleagues run the same research agent with nothing summarized or dropped, and they report different problems. Hers finishes but is slow and hazy on early details, while his halts before producing an answer. Context window size can explain both. The Claude Cookbook's context engineering notebook (March 20, 2026) examined one unmanaged run through two lenses. On a 1M-token window, which Claude Sonnet 4.6 and Claude Opus 4.6 provide, the run completed at 335,279 tokens but faced context rot, the loss of recall as the window fills, along with prefill latency that grows with context length. On the 200K-token window of earlier models, it followed the same trajectory until crossing 200K and then stopped hard. The 200K view came from clipping the same recorded trajectory, with no second run. Both colleagues have reason to consider the Claude API's compaction and tool-result clearing.